**Q: I keep seeing MCP come up around the Anthropic Go SDK. I've found references to "tool helpers" and to "tunnels". Did these ship together?**

They are separate additions that shipped about ten weeks apart. MCP stands for Model Context Protocol, an open standard. The Anthropic Go SDK (anthropic-sdk-go) added MCP tool helpers in version 1.41.0, released 2026-05-06. Support for MCP Tunnels followed in version 1.58.0, released 2026-07-16. A project on 1.41.0 through 1.57.0 has the tool helpers but no MCP Tunnels support, so use 1.58.0 or later if you want both. MCP Tunnels was still labeled beta in version 1.77.0 (2026-09-30).